A developer maintains a PHP booking assistant for a chain of hair salons. A helper builds each customer turn by passing the text first and the speaker second, and she is upgrading to the Claude API PHP SDK version that uses API version `2026-10-21`.

In that SDK, `MessageParam::with()` and `BetaMessageParam::with()` remain, and each returns the class that goes with the `role` it receives. Calls with named arguments need no change. Her call is positional, though, and `role` is now the first parameter. She can either swap `content` and `role`, or call `with()` on the class for the role, which takes no `role` at all. Her helper only builds user turns, so the second option fits:

```php
// Before
MessageParam::with('Hello, Claude', 'user');

// After
UserMessageParam::with('Hello, Claude');
```